After a long afternoon of cleaning up build scripts, Kwame wants to know how much that one sitting with Claude Code consumed. So far he has guessed from how long the replies seemed to take.

Claude Code has a command for this. Typed inside the session, it shows what the current session used:

```text
/usage
```

The figure to look for is the session's token total. The rest of the screen varies by plan, so when Kwame compares notes with a colleague on a different plan, their displays may not match beyond that number.

The report covers only the session he is in. If he wants to set several sessions against each other, for example the same prompt at different effort levels (the setting for how hard the model works), he has to check `/usage` in each one and write the totals down.